**Harmless on the first try, final on the second**

A `429`, a `503` refusal or a failed connection releases a Linked billing customer's refresh token when it happens on the first request. The same outcomes are final when they hit the repeat that follows a lost first request, which might already have used the token. Anthropic's Python sample for the Claude Platform OAuth beta goes on only if the repeat succeeds with `200`. Even `invalid_grant` on the repeat doesn't change the recorded reason, which remains `hold_reason="lost"`. All of these failures, along with any other `httpx2.TransportError` or status, end in `RefreshOnHoldError`.